Claude Sonnet 4.6's price list has five per-token rates and one discount. MTok stands for one million tokens.

| Item | Price |
| :-- | :-- |
| Input | $3 / MTok |
| Output | $15 / MTok |
| 5-minute cache write | $3.75 / MTok |
| 1-hour cache write | $6 / MTok |
| Cache read | $0.30 / MTok |

The three cache rows belong to prompt caching, and their amounts are specific to this model. Requests sent through the Batch API get 50% off input and output.